**Q: What arguments does `read_console` take in the Claude beta Messages browser toolset? Do I have to say which tab?**

The input type, `BetaBrowserReadConsoleInput`, has a single field, `tab_id`, and it isn't required. It is an optional string or null that names the tab to act on. When `tab_id` is omitted, `read_console` defaults to the active tab. An input that targets a specific tab looks like this, with a placeholder standing in for the real identifier:

```json
{ "tab_id": "<tab_id>" }
```

Tab identifiers are available from `list_tabs`, which reports each open tab's tab_id, title and URL, and from `new_tab`, which returns the tab_id of the tab it opens. The `read_console` tool itself returns the tab's console log entries, errors and warnings.